**I swapped out the archived subagent in my agent's config. Can I go straight to unpausing the deployment?**

One step is still missing. A Claude Managed Agents scheduled deployment (beta) keeps its agent version even when the agent changes, so yours still points at the version containing the archived subagent, the one that produced `agent_archived_error`. The recovery runs in this order:

1. Update the agent to remove or replace the subagent, which you have done.
2. Update the deployment, passing the same agent ID in `agent`. This moves the deployment to the agent's latest version.
3. Unpause it.

The last step in the Python SDK:

```python
client.beta.deployments.unpause(deployment.id)
```